**Who holds the keys before and after an EFS link?**

*We keep admin roles split: one person runs the customer-facing Claude organization, and others run the staff ones. Can that arrangement stay once we link them for Enterprise Frontier Safeguards?*

At least one person has to span them all. To link an internal organization (the one for staff use of Claude) for Enterprise Frontier Safeguards (EFS, in beta), you must be an admin of the organization that carries your customers' traffic and of every organization you link to it. The requirement continues afterwards: changes in the Verification Portal are limited to someone who is an admin of all the linked organizations. Settle who that person is first, because the link can't be undone.